**Context updates as their own `text` block**

A dedicated `text` block in the next user message tells Claude about a changed date, file, or similar value. It goes after any tool results:

```json
{
  "role": "user",
  "content": [
    { "type": "text", "text": "Environment update: the current branch is now release-2." },
    { "type": "text", "text": "Run the tests again." }
  ]
}
```

The value is stated only when it changes and is then left in place. On Claude API models with preserved thinking, such as Claude Opus 5.5, `system` and the first message are resent exactly as first built.